Names like test or run are too generic for a Claude Code plugin command; a descriptive action name is preferred, with hyphens between words and possibly a prefix specific to the plugin. Namespacing helps as well, since it keeps names from conflicting, gathers related commands into logical groups, and is visible in the output of `/help`. These conventions and benefits are set out in the command-development skill of the plugin-dev plugin in anthropics/claude-plugins-official.